**Q: I've run investigations for years, and my worry with automated review is always the document that slips through. How does the claude-for-legal investigation skill address that?**

The internal-investigation skill in Anthropic's employment-legal plugin calls this the "missed needles" concern and presents its post-batch report as the answer. Its reasoning has three parts: the pull criteria that decide what gets surfaced are documented, the surface ratio (surfaced against reviewed) is visible, and the attorney can review the full document log at any time. The skill also ties this to later questions. It notes that "I have not seen any document on [topic] in the [N] documents reviewed" is a meaningful statement only because every reviewed document is logged, including those judged not significant.